The Descrybe Legal Engine listing in the Claude marketplace names 13 tools for its Descrybe Connector, which gives Claude legal research tools for U.S. primary law. In the listing's order, they are `analyze_legal_question`, `search_cases_by_concept`, `search_case_text`, `find_case_from_reference`, `extract_case_references`, `get_case_details`, `get_case_pdf`, `get_case_passages`, `get_case_summary`, `search_laws_and_rules`, `check_case_status`, `find_cases_that_cite` and `verify_quote`.